**Describing catalog photos that are already online**

A shop's database stores the web address of each product photo, and a Python job asks Claude Opus 5.6 to describe them. Reading and base64-encoding each photo in the job is unnecessary, because the Claude API accepts the address directly. The job builds a URL image block, an image content block whose `source` contains only `"type": "url"` and the `url` value, and sends it with the Anthropic Python SDK:

```python
response = client.messages.create(
    model="claude-opus-5-6",
    max_tokens=16000,
    messages=[{
        "role": "user",
        "content": [
            {"type": "image", "source": {"type": "url", "url": "https://example.com/image.png"}},
            {"type": "text", "text": "Describe this image"}
        ]
    }]
)
```